# Meeting minutes: operations sign-off for Enterprise Frontier Safeguards

**Subject:** Enterprise Frontier Safeguards (EFS, in beta) on Claude Models on Google Cloud (Anthropic managed)
**Present:** cloud admin, Organization Admin, review lead

**1. Where settings are changed.** The Organization Admin explained the selector at the top of the Claude Console's Data retention page (platform.claude.com/data-controls/retention). **Organization** is for adding the bucket and encryption key. Switching to a workspace is for choosing its **Enterprise Frontier Safeguards** card, storage and key. The cloud admin pointed out that Cloud Audit Logs leaves out some edits made there: storage destinations, the policy for new workspaces, and a workspace's storage, key, or Anthropic Human Review.

**2. Bucket.** The group chose a new Google Cloud Storage bucket for this organization alone, to be created and tested before EFS is turned on; an organization that already has a bucket may reuse it. Members acknowledged that once a workspace uses the bucket, its storage destination can't be deleted and its tie to the organization is treated as permanent. Any later move starts with the Anthropic account team.

**3. Key.** A customer-managed key is attached by selecting it under **Encryption key** while turning on EFS. Since this can't be undone, the cloud admin will read the limitations of customer-managed keys before the workspace is saved or created.

**4. Transcripts.** The Organization Admin will verify the **Compliance API** toggle on the Compliance page (platform.claude.com/data-controls/compliance) before any request is sent and keep it on. Requests sent while it's off might lack a Transcript even after it's enabled.

**5. Review.** Anthropic Human Review is always off with EFS, and saving with the bucket switches it off. After that takes effect, Anthropic's small, specialized team no longer reviews new prompts and responses. The review lead takes on Safety Cases and bucket monitoring, because the 7 days to respond begin when Anthropic sends a Safety Case.